**Dynamic workflows (Claude Code 2.1.154)**

Dynamic workflows are a feature that Claude Code, the agentic coding tool that runs in the terminal, introduced in version 2.1.154. A user asks Claude to create a workflow, and Claude orchestrates the work across tens to hundreds of agents in the background. The changelog gave the aim as letting users take on larger, more complex tasks. A slash command displays the user's runs:

```
/workflows
```